**Q: I use a toolset with a `confirm` step. Won't eager running skip confirmation or fire all of its calls at once?**

It does neither. In the Anthropic TypeScript SDK's beta tool runner, setting `runToolsEagerly: true` together with `stream: true` lets tools start while the reply is still streaming. Calls that belong to a toolset follow an extra condition: one starts early only when the toolset's earlier calls have ended, and otherwise it waits for the reply.

Confirmation stays in place. The toolset's `confirm` is still asked before each call runs, including calls that start early.